**How to Take Open Etsy Orders from Queue to Shipment with Order Management for Etsy**

Order Management for Etsy, a plugin in the Claude marketplace, includes several skills, which are named tasks that a seller uses in chat. Four of them can be arranged into one possible shipping routine. The descriptions below follow the plugin's listing.

1. **Find out what is urgent.** Ask what to ship today, or which orders are late, open or pending. The orders-to-ship skill shows the open Etsy orders that still need to be shipped, puts the most urgent first, and includes ship-by dates and personalization.

2. **Review custom text before production.** If you engrave, print or embroider names, use check-personalization before you make the items. It goes through the personalization text in open orders and finds what is missing, unclear or too long.

3. **Build a list to work from.** The packing-list skill produces either a packing list or a production list. You can have it grouped by order or by product, and it carries options, quantities and exact personalization. Requests for a pick list or for packing slip text also belong to this skill.

4. **Record the shipment.** Paste your tracking numbers, bring a carrier export, or ask to complete or close orders. The add-tracking skill adds tracking numbers to the Etsy orders or marks them as shipped, and it does so after you check each match.